**Why one prompt for every session stalls a long job**

A logistics firm's engineer asks Claude to build a freight-quoting service over several days. The job outgrows a single context window, the amount of text Claude can hold at once, so her script restarts Claude repeatedly with the identical instruction: "build the quoting service." Every restart lands in a project with no tests and no list of what remains.

Anthropic's prompting guidance for current Claude models recommends two prompts. The very first context window gets its own, devoted to building a framework: writing tests and creating setup scripts. Each later window gets a prompt about iterating on a todo-list.

```text
First window: Write the tests and setup scripts for the quoting service.
Later windows: Work through the todo-list, one item after another.
```

Her script now checks whether a run is the first one and sends the matching prompt.